**How do I stop my shell's region from ending up in the AgentCore runtime when I update the long-horizon coding agent demo?**

LEARNINGS.md in `anthropics/riv2025-long-horizon-coding-agent-demo` gives two immediate options. One is to always pass the region explicitly:

```bash
make update-runtime-env AWS_REGION=<REGION>
```

The other is to run `unset AWS_REGION` first, so that the Makefile's `?=` default takes effect. Either prevents a wrongly exported region from being baked into the runtime, where it breaks Secrets Manager lookups.

The root fix, listed as still needed, belongs in the Makefile. When constructing the runtime env var block, it should use `CF_REGION`, a non-exported internal variable, rather than `$(AWS_REGION)`:

```makefile
"AWS_REGION": "$(CF_REGION)"
```

That change isolates the runtime's `AWS_REGION` from the shell environment.